`zoom-rest-api + zoom-mcp` is the hybrid route defined by the `zoom-general` skill of the partner-built Zoom plugin in `anthropics/knowledge-work-plugins`. It is meant for enterprise AI architecture that has a stable core plus an adaptive AI layer. In this split, the APIs run core system actions, while MCP exposes curated AI tools and context. `zoom-general` prefers the hybrid whenever the user needs both stable automation and AI-driven interactions.